Better skill recommendations from the Legal Builder Hub plugin come from keeping three things current: practice type, industry, and watched registries. Changes to them take effect because each run of `/legal-builder-hub:registry-browser` or `/legal-builder-hub:related-skills-surfacer` makes the hub re-read the user's practice profile. In this plugin from Anthropic's claude-for-legal repository, the profile is stored at `~/.claude/plugins/config/claude-for-legal/legal-builder-hub/CLAUDE.md`.